**Q: I'm adding a name tag over my video with a Zoom app in camera mode. My coworker says only I will see it, like a local preview. Is she right?**

She is mistaken. With the Zoom Apps Layers API, camera mode content is seen by all participants. The limit is on where it appears: only on the video feed of the user running the app. Your name tag would show up for everyone in the meeting, on your video and nobody else's.

Immersive mode content is also seen by all participants, but that mode controls the entire meeting view instead of a single camera feed. The partner-built Zoom plugin's camera mode example, in its zoom-apps-sdk skill, lists the camera mode audience as "All see it on this user's feed".